**Q: Every file's digest matched the `skills/list` entry. That means the skill is safe, yes?**

A match proves less than that. In SEP-2640, the MCP Skills Extension (created 2026-04-23, Final), the per-file digests in a skill listing are explicitly not a security boundary. They are unsigned, and the server that supplies them is the same one supplying the content. A match confirms only that the listing and the files you fetched are consistent. Digests cannot establish that the content is trustworthy, not even at the moment the user approved it, since the server writes both the listing and the body. They offer no defense against the server itself, and they cannot detect an intermediary that rewrites listing and content together.